**We were going to staff our AI center of excellence entirely from one department. That fits Anthropic's advice for retailers, doesn't it?**

It doesn't. Anthropic's Enterprise AI Transformation Guide for Retail recommends that a center of excellence, a specialized team dedicated to sustaining and expanding AI capabilities, have cross-functional representation. The stated purpose is to prevent siloed thinking, and the guide calls for domain experts from each major function to be included. It pairs this with a second structural recommendation: the center should have clear accountability.